**Why a running app hasn't switched SSH clients yet**

An administrator pushes `system-openssh` from the Enterprise Admin Console or a bootstrap server, and a running copy of Claude Desktop doesn't adopt it. That is expected: from those two origins, only `builtin` is accepted while the app stays open, after two consecutive configuration checks report it. Any other value arrives no later than a reopen followed by a configuration download. An edit in the Windows registry is picked up at the next check. These timing rules belong to the `sshTransport` key.